Claude Fable 5.2, Claude Fable 5.1, and Claude Fable 5 each support programmatic tool calling, which lets the model invoke your tools from code it runs in a code execution container. Support is through the Messages API and covers all four platforms that offer the feature: the Claude API, Claude Platform on AWS, Claude Models on Google Cloud (Anthropic managed), and Microsoft Foundry (hosted on Anthropic). The code execution tool must be version `code_execution_20260120` or later.